**Q: A freshly issued Zoom Video SDK token comes back as expired right away. My hunch is that the server's clock could be off. Reasonable?**

Yes, that is one of the two things to check. The failure diagnostics in the Video SDK Token Contract Test Spec, a reference file of the partner-built Zoom plugin in Anthropic's knowledge-work-plugins repository, cover the case where `token expired` appears immediately. The spec says to check server clock drift and the TTL config.

Clock drift means the server's time has moved away from the correct time. TTL, or time to live, is how long the token stays valid. Look at the TTL configuration as well as the clock, since the spec names both for this symptom.